`app.openLink({ url })` is the host-mediated way for an MCP-app widget to open an outbound link, where `app` is the widget's ext-apps `App` instance. Anthropic's `build-mcp-app` skill prescribes it because the iframe sandbox lacks `allow-popups`, so `window.open()` and `<a target="_blank">` both do nothing. For anchors, the widget intercepts the click, cancels the default action and hands the address to the host:

```js
el.addEventListener("click", (e) => {
  e.preventDefault();
  app.openLink({ url: el.href });
});
```